**Q: Users signing in to Claude Desktop with Entra ID for Microsoft Foundry get `AADSTS65001`. What's missing?**

Admin consent. In tenants that disable user consent, sign-in to Claude Desktop on 3P (third-party) with Microsoft Foundry fails with `AADSTS65001` until consent is granted.

On the Entra ID app registration, open **API permissions**, select **Add a permission**, find **Azure Cognitive Services** in the API picker, and add the **Delegated** permission **user_impersonation**. Then select **Grant admin consent**. The permission is what makes your Microsoft Foundry resource accept the issued token, and the app requests it as this scope:

```
https://cognitiveservices.azure.com/.default
```

All three sign-in flows (device code, browser and broker) need it.